**Q: Can my CI jobs call the Claude API without a long-lived secret stored in the pipeline?**

Yes, with Workload Identity Federation (WIF). WIF lets code in CI, on a server, or in a cluster call the Claude API using short-lived tokens, so there is no key to create, copy, or rotate.

The prerequisite is an identity provider: a service that hands your workload a signed token stating what the workload is. Many platforms call these OIDC tokens. GitHub Actions, AWS, Google Cloud, and Kubernetes all issue them.

With WIF, your job acts as a service account, a named non-person identity in your Claude Console organization, and its access token is scoped to one workspace.